**Decision guide: writing a new skill or agent for Claude for Financial Advisors**

These questions apply the contributing rules of Anthropic's Claude for Financial Advisors plugin, a set of Claude Cowork workflows that draw live data through third-party connectors.

**Where does the new file go?** A skill is written in `skills/<skill-name>/SKILL.md`, with `name` and `description` frontmatter like that of the existing skills. An agent is written in `agents/<name>.md`; it needs a single, narrow job and a statement of the connectors it reads from.

**Is the skill's description long?** Shorten it, since the description is the trigger signal. Supporting material has its own homes, `skills/<skill-name>/templates/` and `skills/<skill-name>/references/`.

**Does the skill write to an external system?** If so, each write must pause for the advisor's approval. Drafting a CRM note, a task or a client message is permitted, provided that the skill stops and asks before anything leaves the session.

**Does it recommend or execute a trade?** The design rules forbid both. A skill's role is to describe options and surface data, leaving the advisor to decide.

**Might a client see the output?** Then the skill must state that fact and point at `/compliance`, the compliance check that client-facing output routes through.

**What happens when a connector is unavailable?** The skill should degrade gracefully, which the rules define as falling back to paste or upload rather than failing.